Two tool servers support a campground-booking business, both speaking Model Context Protocol (MCP). One answers on a public web address. The other, for gate codes and cabin cleaning, lives on the office network with no way in from outside. The developer wants one agent to use both.

Claude Managed Agents (beta on the Claude API and Claude Platform on AWS) offers a route for each. With the MCP connector, Anthropic makes the connection, so the server needs an HTTP endpoint Anthropic can reach, directly or through an MCP tunnel. The public server qualifies.

The office server fits the second route: declare its tools as custom tools and let a self-hosted worker, the process running in your own sandbox, act as the MCP client. No inbound connectivity from outside is needed. Anthropic still receives the tool definitions, each call's input and each result.